**Modeling `advisor_tool_result` in my own types**

*I'm writing data classes for Claude API responses. Can `content` on an `advisor_tool_result` block be one fixed shape?*

Model it as a union, because the field has more than one possible shape. The block holds the outcome of consulting the advisor model through the advisor tool (beta, type `advisor_20260301`), and one member of its `content` union is an error object:

```json
{"type": "advisor_tool_result_error", "error_code": "max_uses_exceeded"}
```

That member appears when a request exceeds `max_uses`, the optional field on the tool definition that caps advisor consultations per request. With `"max_uses": 2`, for example, going past two consultations in one request produces this object as the block's `content`. Give your types a variant for `advisor_tool_result_error` and check for it before treating the content as advice.